# Questions and answers: printable math handouts from k12-lesson-differentiation

**When does the skill use a Design canvas?**
The `k12-lesson-differentiation` skill, part of Anthropic's k12-teacher-skills repository, turns to `rendering/claude-artifact.md` when its step 5b finds a Design type. Claude then builds one canvas for the lesson.

**What does the teacher do with it?**
The canvas holds US-Letter pages. The teacher edits them in place in Claude and exports a PDF to print.

**How should the handouts look?**
Warm, visual, generous, and instantly clear about what to do first. The skill asks for big friendly type for young readers, a prominent spot for the rule or big idea, and open room to write. If the teacher named a home language, key words carry a gloss in it.

**Are emoji allowed?**
Yes, along with color, illustration and picture cues. According to the skill, the Design type's "never emoji" rule is about icons in polished design work.

**Does that freedom extend to hand-drawing a coordinate plane in HTML?**
No. A figure that has to be exact comes from a short Python script. With matplotlib in the sandbox, `fig.savefig("figure.svg")` and `fig.savefig("figure.png")` write the two formats. Without it, the script writes plain SVG from the standard library.

**How does a figure print at true size?**
Its dimensions are set in inches, using `figsize` or 96 px per inch in SVG. Each figure is drawn a single time and reused.

**Which figures qualify?**
Coordinate planes, number lines, grid or dot paper, bar and line charts, fraction bars, clock faces, labelled shapes, circles and angles.

**What drawing standards apply?**
Black on white, for photocopying. Grid cells are square and at least a quarter inch, so −8 to 8 takes about 4 inches. A number line for students to mark covers most of the page's width, and a figure that students plot or mark on is drawn blank.